**Q: I figured I'd push my skill bundle through the Files API first and then register it as a skill. Is that the flow?**

That step isn't part of it. A custom skill bundle, meaning a directory with a `SKILL.md` file and any supporting files, is uploaded directly to the Skills API. It does not go through the Files API.

With the Anthropic Python SDK, the files travel in the call that creates the skill:

```python
import anthropic
from anthropic.lib import files_from_dir

client = anthropic.Anthropic()

skill = client.skills.create(
    files=files_from_dir("example_skill"),
)
```

The returned `skill.id` is the `skill_*` ID that you use to attach the skill to an agent in Claude Managed Agents (beta).